A language school's portal produces worksheets with Anthropic's ready-made Word package. The academic director now wants the school's own worksheet method used instead, and the developer has penciled in a week for rewriting the request code.

The request code barely changes. Both packages are Agent Skills, folders of instructions, scripts, and resources, and the Messages API integrates Anthropic and custom Skills identically. They share one `container` structure, both require the code execution tool in `tools`, and both run in the same execution environment. What differs is their origin and their management: Anthropic builds and maintains its Skills, while the school uploads and manages its own through the Skills API. In Python, only the entry's values are swapped:

```python
# before
{"type": "anthropic", "skill_id": "docx", "version": "latest"}
# after (placeholder ID)
{"type": "custom", "skill_id": "skill_01AbCdEfGhIjKlMnOpQrStUv", "version": "latest"}
```